**I set an ack emoji in the Claude Code Telegram plugin and nothing shows up, no error either. Any emoji should work, shouldn't it?**

Not any emoji. `ackReaction` makes the bot react to an inbound message on receipt, but Telegram accepts only a fixed whitelist of reaction emoji and silently ignores everything else. A non-whitelisted choice therefore produces neither a reaction nor an error. Emoji on the whitelist include 👍, 🔥, 🎉 and 👀. In the Telegram plugin for Claude Code, set one like this, or pass an empty string to disable the reaction:

```
/telegram:access set ackReaction 👀
/telegram:access set ackReaction ""
```